A gifted-program coordinator keeps hearing the same complaint from parents: their children finish the science work early and are handed another page of similar questions. She wants a way to tell a real challenge from extra volume.

The `k12-lesson-differentiation` skill in Anthropic's anthropics/k12-teacher-skills repository builds such a check into its science reference, `references/science.md`. Every above-level extension, the added work for the highest tier, must answer one question: "what new thinking does this require that the at-level student isn't already doing?" The reference then names three kinds of extension to reject: more of the same investigation, a longer worksheet, or a notation swap only. A task that repeats the class experiment a few more times fails the test, because the student does the same thinking again. The skill directs Claude to apply this test to each above-level extension it writes.